Luis is wiring a weather lookup into a chat app for sailing clubs. His parser expects the server's answer to be one plain string, and it breaks because a list comes back.

That list is by design. In the Model Context Protocol (MCP), the result of a `tools/call` request returns a `content` array of content objects, which allows rich, multi-format responses such as text, images and resources. A text-only answer looks like this:

```json
{
  "jsonrpc": "2.0",
  "id": 3,
  "result": {
    "resultType": "complete",
    "content": [
      {
        "type": "text",
        "text": "Current weather in San Francisco: 68°F, partly cloudy with light winds from the west at 8 mph. Humidity: 65%"
      }
    ],
    "_meta": {
      "io.modelcontextprotocol/serverInfo": {
        "name": "example-server",
        "version": "1.0.0"
      }
    }
  }
}
```

Even a single sentence arrives as an object inside the array. Luis changes his parser to loop over `content` and read each object's `type`.